Two colleagues at a nonprofit sit down to improve how they use Claude Code. Amara wants help writing the rules that drive automated behavior. Dev is starting a donor dashboard and wants a workflow that carries a new piece of functionality from start to finish.

Each has a matching official plugin, according to the skills reference in the claude-code-setup plugin. Both plugins supply a skill, which is packaged expertise with workflows, reference materials and best practices.

Amara's answer is the hookify plugin. It provides the writing-rules skill, which is best for creating hookify rules for automation. Dev's answer is the feature-dev plugin. Its skill shares the name feature-dev and offers an end-to-end feature development workflow.

Both are pre-built, so neither colleague has to author a skill file. They install the plugins with `/plugin install`.